Customer requests for quotation, or RFQs, reach a plant in many formats. One may be a phone photo of a marked-up print, another a forwarded thread, and others a portal export, a spreadsheet or a PDF drawing package. Reading the request in the form in which it came is the job of customer-inquiry-intake, a skill in the Claude for Manufacturing plugin on the claude.com marketplace.